Above the first user turn, the transcript view of a hillclimb eval report (claude-api skill, state schema v2) shows the artifacts that a test case was given as input. An adapter supplies them as a list on the case's `Example` record. Every item names its location in `ref` and may add a `kind` and an `alt` string, following the `Attachment` type. The list's field is `Example.attachments`:

```ts
attachments?: Attachment[]   // each: { kind?, ref, alt? }
```